Four optional inputs and five read-only outputs describe a connected Slack workspace in the Anthropic Terraform provider. What comes back is two timestamps (`created_at`, `updated_at`), the workspace's `settings`, Slack's own identifier under `slack`, and the origin of each setting under `sources`. What can be supplied is `id`, `find_one_by`, `include_inherited` and `betas`. Together these nine top-level fields make up the `anthropic_beta_claude_tag_slack_workspace` data source.

```hcl
output "workspace_settings" {
  value = data.anthropic_beta_claude_tag_slack_workspace.main.settings
}
```